**Authenticating an Asana call from the asana-api skill**

A placeholder token is enough when calling Asana through the asana-api skill in Anthropic's claude-tag-plugins repository, because the runtime injects the real value. The skill's endpoint reference says that all calls send `Authorization: Bearer ${ASANA_TOKEN}` along with `Accept: application/json`, and that writes also send `Content-Type: application/json`. A read of the authenticated user looks like this:

```
GET https://app.asana.com/api/1.0/users/me
Authorization: Bearer ${ASANA_TOKEN}
Accept: application/json
```

As that URL shows, endpoint paths hang off one shared root, `https://app.asana.com/api/1.0`.